Prompt caching takes up three lessons in Claude Academy's course "Claude with Google Cloud's Vertex AI": one named for the feature itself, one on its rules, and one showing it in action. Extended thinking, image support and citations come just before them with a single lesson apiece. A learner seeking any of these four topics should open the module titled "Features of Claude".